**Q: My service needs to talk to our team's LiteLLM instance and pick up the right secrets. Is there a shortcut in the Ankra plugin for Claude?**

A: There is a slash command for it:

```
/ankra-connect-app
```

In the Ankra plugin, this command connects an application to an existing platform service and its secrets. The examples given in its description are LiteLLM, Harbor, a database and an internal API, so your LiteLLM case is one of those named. The word "existing" matters: the command is for connecting to a platform service that is already in place, together with that service's secrets.